**Three levels of control over a directory plugin**

Optional, installed automatically but removable, or mandatory: these are the three ways an administrator can offer a plugin deployed through the system-wide `org-plugins/` folder in Claude Desktop on 3P. Each level matches one string. An optional plugin uses `"available"`, which is also what applies when nothing is set. A plugin that arrives on its own but can be removed uses `"auto_install"`, and a mandatory one uses `"required"`. The chosen string goes in the plugin's manifest, `.claude-plugin/plugin.json`, as the value of `installationPreference`.

```json
"installationPreference": "available"
```